Most exchanges in a knitting-pattern helper on Claude Sonnet 5.5 come fast, though now and then a knitter finishes a few rows before replying. The developer wants to avoid both rewriting the chat and paying for long storage throughout. Keep-alive requests fit: small requests, sent with `max_tokens: 1` in Anthropic's test, that refresh the 5-minute prompt cache during a pause. Anthropic measured them on Claude Sonnet 5.5 on September 24, 2026, on a 20-issue triage job with pauses of 6 to 32 minutes. They cost 16% less than the 1-hour setting on average with 5% of turns paused and 8% less with 10%. Re-billing each keep-alive session's own tokens at 1-hour prices gave 15% to 16% less and about 10% less. With a pause of 6 minutes or more before every turn, keep-alive cost more.